**Q: Why does the Small Business plugin default to an HTML page? I run a small shop and I'd have guessed Word would be the obvious choice.**

Anthropic's Small Business plugin gives its reasoning in `small-business/shared/document-format.md`. The file says the HTML artifact, a styled page, is what most owners want most of the time: it is easy to view, easy to share a link to, and there is nothing to download.

Word remains one of the options. The file describes .docx as suited to owners who print, email documents as attachments, or need to hand-edit in Word before sending. It describes plain markdown or text as suited to owners who paste content into their own tools, such as a job board, an ATS or a CMS, rather than sending a file as-is.